**Fields in the List Service Accounts example response**

In the example response for the Claude API's List Service Accounts endpoint (`GET /v1/organizations/service_accounts`), a service account in the `data` array has eleven fields: `id`, `name`, `description`, `organization_role`, `type`, `created_at`, `created_by_actor_id`, `updated_at`, `updated_by_actor_id`, `archived_at` and `archived_by_actor_id`. The three `_at` fields hold timestamps in the example. Calling the endpoint requires an OAuth access token with the `org:admin` scope; Admin API keys are not accepted.